Eric Pace, Head of AI at Cox Communications, put the company's way of choosing AI projects into one line: "I don't need a thousand flowers to bloom, I need 10 that produce value." He said it in a Q&A with Anthropic published June 25, 2026, while explaining how Cox keeps the ideas of its 15,000 colleagues from turning into disconnected projects by passing them through a funnel that gates use cases.